**Bringing the lockfile and environment in line with upgraded Claude API code**

Edited call sites are only part of a Python project's move from `anthropic` 0.x to 1.x; the declared dependencies must match. Keep the existing pin style while raising the SDK requirement to 1.x, then regenerate the lockfile, such as `uv.lock` or `poetry.lock`. Where application code now contains an `httpx2` import, declare the package too:

```text
httpx2>=2.0
```

One package goes away altogether, and `pip uninstall httpx-aiohttp` removes it from the environment.